**I've always assumed Claude batches are plain text in, text out. If my requests need to search the web or run code, do I have to go back to regular synchronous calls?**

No, you can keep them in the batch. Every server tool, meaning a tool handled on the server side, works in Message Batches API requests: web search, web fetch, code execution, MCP connectors, advisor, and tool search.

The batch worker executes the same server-side agentic loop that the synchronous Messages API uses. Two behaviors differ in batches. The loop can run more iterations in a turn before returning `stop_reason: "pause_turn"`, and the worker throttles `web_search` per organization, retrying throttled requests automatically.